**Issuing a 90-day MCP tunnel certificate on OpenSSL 1.1.x**

Hosts running OpenSSL 1.1.x lack the `-copy_extensions` option, which requires OpenSSL 3.0 or newer. The manual Docker Compose install for Claude Platform's research preview MCP tunnels avoids depending on it. When the self-signed CA (`data/ca.crt` and `data/ca.key`) signs the request in `/tmp/server.csr` to issue the proxy's 90-day server certificate, the extensions are read from a separate file, `data/tls.ext`:

```bash
openssl x509 -req -in /tmp/server.csr \
  -CA data/ca.crt -CAkey data/ca.key -CAcreateserial \
  -out data/tls.crt -days 90 \
  -extfile data/tls.ext
```

The option that supplies that file is `-extfile`.